# Briefing for Security Leaders: A Rising Bar for AI Agent Security

**Subject:** Anthropic's guide "Zero Trust for AI Agents", which grades controls in three capability tiers (Foundation, Enterprise, Advanced).

**The argument.** Anthropic holds that spotting and mitigating current threats leaves a security program reactive and forever in pursuit of the next exploit. Its proposed firmer ground is to build agentic solutions on Zero Trust principles, under which access is verified rather than assumed.

**What has already moved.** The floor of Foundation, the entry tier, has been raised. AI-accelerated offense has shortened exploitation timelines, and as a result friction-only controls no longer count as Foundation-level security.

**What is expected to move.** As the space evolves, Anthropic anticipates that Advanced will become the Enterprise standard and that Enterprise will become Foundation. All of the capabilities in the guide exist today, though tooling and adoption have not finished maturing. The countermeasures also depend on supporting infrastructure and services around the agentic deployment.

**Who needs Advanced now.** Most organizations can regard it as aspirational. It is the baseline for highly regulated industries, national security applications, deployments where a breach carries severe operational or financial consequences, and organizations whose threat model includes sophisticated adversaries.

**What Advanced requires for agent identity.** The capability is hardware-backed identity with attestation, which has three parts:

- Agent credentials are kept in hardware security modules (HSMs) or trusted platform modules (TPMs).
- Remote attestation confirms an agent's integrity before any access is granted.
- Confidential computing enclaves are used for sensitive operations.